**Recipe: asking Claude Managed Agents for a file that gets checked**

*Use when* the session exists to produce one deliverable that can be verified: an artifact, a report or a PR.

*Ingredients.* A session already created with the Python SDK, one sentence naming the deliverable, and a rubric, which is the list of criteria the work is graded against.

*Step 1. Pick the kickoff event.* Send `user.define_outcome` in place of `user.message`. The harness then grades every iteration against your rubric, and the agent revises until the work passes. The two events are alternatives for the kickoff, so send one and not both.

*Step 2. Draft the criteria.* Begin from a starter and tune it. This one covers location, sourcing, structure, freshness and completeness, one line each:

```python
STARTER_RUBRIC = """# Report rubric - starter, tune the criteria
- Output is a single `report.md` in /mnt/session/outputs/
- Every claim cites a source URL
- Includes a summary table with one row per competitor
- Prices are current as of the run date and each row says where it was read from
- No placeholder text, TODOs, or empty sections remain
"""
```

*Step 3. Send it.* The task goes in `description`; the criteria go in `rubric`, wrapped as a `text` object.

```python
client.beta.sessions.events.send(
    session_id=session.id,
    events=[
        {
            "type": "user.define_outcome",
            "description": "Write a competitor-pricing report as report.md",
            "rubric": {"type": "text", "content": STARTER_RUBRIC},
            "max_iterations": 5,
        }
    ],
)
```

*Step 4. Set the iteration count.* `max_iterations` is optional. Omit it and the outcome gets 3; this recipe asks for 5; the ceiling is 20.

*Note.* This particular job reads live prices, so its agent needs `web_search` and `web_fetch` enabled and an environment that lets them reach the sites.